Patrons keep asking a theater's chat assistant whether balcony seats remain for tonight's show, and it can't say. The developer hopes that letting Claude reason longer will fix the gap.

It won't, because thinking on Claude Platform supplies room to reason and no new facts. Thinking is the step in which Claude works through a problem before answering. With it on, Claude still draws on the same three things: the developer's prompt, tool results and its training. Tonight's seat count is in none of them unless the app puts it there.

The fix is to include current availability in the prompt or give Claude a tool that returns it. Once the seat map is available, thinking becomes useful for the multi-step part, such as finding five adjacent seats under a price limit. On the Messages API, `thinking` set to `{"type": "adaptive"}` handles that reasoning.